`client.skills.versions.create()` in the Claude Python SDK creates a new version of a custom Agent Skill, an uploaded folder of instructions, scripts and resources. It takes the `skill_id` and the files, which `files_from_dir` from `anthropic.lib` reads from a directory. The returned object's `id` goes in the `version` field of a Messages request, which also needs the code execution tool.

```python
from anthropic.lib import files_from_dir

client = anthropic.Anthropic()

new_version = client.skills.versions.create(
    skill_id="skill_01AbCdEfGhIjKlMnOpQrStUv",
    files=files_from_dir("financial_skill"),
)

response = client.messages.create(
    model="claude-opus-5-6",
    max_tokens=4096,
    container={
        "skills": [
            {
                "type": "custom",
                "skill_id": "skill_01AbCdEfGhIjKlMnOpQrStUv",
                "version": new_version.id,
            }
        ]
    },
    messages=[{"role": "user", "content": "Use updated Skill"}],
    tools=[{"type": "code_execution_20250825", "name": "code_execution"}],
)
```